The TypeScript SDK's version of webhook-driven wake for a Claude Managed Agents self-hosted worker mirrors the Python one, using camelCase option objects. `unwrap` verifies the delivery, `poller` drains the work queue, and `handleItem` runs each claimed item, called `work` below. Run the drain as a detached promise, since a session run outlives the webhook delivery timeout.

```typescript
// verify the delivery
client.beta.webhooks.unwrap(body, {headers})

// drain the queue
client.beta.environments.work.poller({environmentId, environmentKey,
  blockMs: null, reclaimOlderThanMs: 2000, drain: true, autoStop: false})

// run one claimed item
client.beta.environments.work.worker({workdir}).handleItem({workId,
  environmentId, sessionId, environmentKey, workSecret: work.secret})
```